EFS, Anthropic's Enterprise Frontier Safeguards beta, treats Claude Opus 5.6 differently on two platforms: Amazon Bedrock and Claude Models on Google Cloud (Google managed). On either one, this model's data might not be written to your bucket. Eligible customers there can qualify for Zero Data Retention (ZDR) on Claude Opus 5.6 with no bucket at all. Google Cloud customers have an extra step: get your Anthropic account team to confirm ZDR for the model before depending on it, even when a bucket is in place.